**Should the input box lock while a tool is working?**

A chat interface has no need to hold back what the user types just because a tool call has no result yet, provided that the Claude Managed Agents session was created with async tools. Without that setting, the agent does nothing else until its calls have results. With it, the agent can reply in the meantime. The client collects input in code separate from its stream-reading loop, keeps no queue, and passes every message to the session immediately with `events.send`.